`127.0.0.1` is the address Claude Code must be able to listen on for the automatic browser return, the step in which the browser hands the sign-in result back without a pasted code. If Claude Code runs inside a sandbox, check that the sandbox's policy allows listening on local ports, then sign in again. If listening should work there and the notice `The browser can't return the sign-in to Claude Code automatically` still appears, run `/feedback` so the report includes your environment details.